An early adopter wired Claude into her bakery's PHP ordering page using the first release of the Anthropic PHP SDK (anthropic-sdk-php), version 0.1.0 from 2025-08-26. A day later she updated. Her failure handling, written against the names from the first release, no longer lined up with what the SDK threw.

The cause was version 0.2.0, released on 2025-08-27. Its single change was a breaking one: errors were renamed to exceptions. Any code written for 0.1.0 that catches or imports the SDK's error names has to move to the exception names when it upgrades to 0.2.0 or later. She searches her `catch` blocks and imports for the old names and updates each one. `APIStatusException`, which gained an error type field in 0.9.0 (2026-04-01), shows the exception style of naming.